**What can make the fallback attempt itself fail?**

*Writing a runbook. The first model refuses, the SDK middleware retries on our backup, and sometimes that second call errors. What should on-call check?*

Two checks belong in the runbook for client-side fallback, the beta SDK middleware that resends refused Messages API requests to the next listed model.

First, look for fast mode. The retry carries `speed: "fast"` over from the original request, and it can fail if the fallback model lacks fast mode.

Second, look for message threads. A retry fails on a request that continues a thread, and the SDK tool runner uses threads by default, so this can apply even if nobody chose them.

Neither case should be confused with every model declining, which returns the last refusal rather than an error.